Staff turnover is high at the veterinary clinics that use a visit-notes app. Its developer stores the email address of whoever approved billing and plans to force a new approval whenever that person quits.

That step is unnecessary with Linked billing, a beta feature of Claude Platform that lets an app bill its Claude API requests to a customer's own Claude organization. The connection belongs to the clinic's whole organization and not to the approver, so it stays when that person leaves.

The clinic manages the connection on the Linked platforms page in its Claude Console (`https://platform.claude.com/keys/linked-platforms`). Any member with the Admin or Billing role can see what the app has cost this month and can set a spend cap, a monthly US dollar limit for the app. To unlink, that member clicks the app, clicks **Unlink**, and confirms in the dialog box.